**Policy error when adding a Claude Code plugin marketplace from our GitHub Enterprise Server URL. Can I fix this myself?**

It takes an admin. A marketplace is a catalog Claude Code installs plugins from, and an organization can restrict which sources marketplaces may come from. A policy error on a GitHub Enterprise Server (GHES) URL means yours has done that. An admin needs to add a `hostPattern` for your GHES host. Don't confuse this with the GitHub access error that can appear when adding a GHES marketplace from claude.ai, which points to your own GitHub Enterprise account not being connected yet.